**True or false: six claims about Claude Platform, checked**

**"Adaptive thinking needs a token budget on every request."** False. Thinking is the phase in which Claude works a problem through in thinking blocks before answering. Setting a fixed `budget_tokens` on each request belongs to extended thinking, the manual mode. With adaptive thinking, whether to think and how much is Claude's decision, request by request.

**"Any Claude model can be told to skip thinking."** False. Turning thinking off, so that the answer comes with no up-front thinking, works only on models that allow it.

**"Editing the system prompt can cost Claude its earlier thinking."** True under preserved thinking. Thinking blocks from earlier turns are used only if the current model can read them and nothing before them has changed, whether system prompt, tools or earlier messages.

**"The OpenAI SDK can call the Claude API."** True, through OpenAI SDK compatibility. That layer is meant for testing and comparing models. Swift developers have a separate route, the Apple Foundation Models package, which exposes Claude as a language model inside Apple's Foundation Models framework.

**"A message's token count is unknown until Claude replies."** False. Token counting gives the count before the message is sent.

**"Domain lists limit web search but not web fetch."** False. Web search is the server tool that searches the web for current information, and web fetch is the server tool that retrieves full web pages and PDF documents from given URLs. Web domain restrictions, lists of allowed or blocked domains, decide which sites either tool can reach. Both tools also offer dynamic filtering, where Claude writes and runs code to filter what comes back before it reaches the context window.